"Appears to hang on first run" is a troubleshooting entry in the README of the Autonomous Coding Agent Demo, part of Anthropic's claude-quickstarts repository. The README calls this behavior normal. During the first session the initializer agent, the first half of the demo's two-agent pattern, is generating 200 detailed test cases, and that takes significant time. Users are told to watch for `[Tool: ...]` output, which confirms that the agent is working.